`BetaTunnelToken` is the object that represents a tunnel's connector token in the Claude API's Tunnels API. Rotate Tunnel Token (`POST /v1/tunnels/{tunnel_id}/rotate_token`) returns it. A 200 response has three fields, `id`, `tunnel_token` and `type`, and `type` is `"tunnel_token"`. The Tunnels API is in research preview, requires the `anthropic-beta: mcp-tunnels-2026-06-22` header, and may change without a deprecation period.

```json
{
  "id": "id",
  "tunnel_token": "tunnel_token",
  "type": "tunnel_token"
}
```